The configuration written by the cold-start interview is what every digest, diff and gap report in Anthropic's `regulatory-legal` plugin reads from. According to the cold-start-interview skill in the `claude-for-legal` repository, a generic configuration gives generic output: a default watchlist, a default materiality threshold, and a digest that "treats every agency speech like an enforcement action." The skill says that the more specific the user's answers are, the quieter and more useful the digests will be.